# Decision Guide: Which Part of the OpenTelemetry Export Answers Your Question?

An organization that deploys Claude Desktop on third-party (3P), meaning the app runs against an inference provider such as Amazon Bedrock, Google Cloud's Agent Platform, or Microsoft Foundry, can send session activity to its own OpenTelemetry collector. The export has several parts. Start from the question you want answered and pick the part that matches.

| Your question | Part of the export | What it gives you |
|---|---|---|
| Which model requests and tool executions took place? | Traces (beta) | Spans for model requests and tool executions |
| What does a given kind of work cost? | Tags (beta) | Cost, by a tag that you define |
| What happened when an EDR sensor was installed? | EDR install events | What Claude's virtual machine reports about the sensor's install |

EDR stands for endpoint detection and response.

**Pick Traces when the subject is activity.** A span covers a model request or a tool execution. The feature is in beta.

**Pick Tags when the subject is spending.** The breakdown follows a tag of your own choosing. Tags are in beta as well.

**Pick EDR install events when the subject is the sensor.** The report originates in Claude's virtual machine and concerns the install of the EDR sensor.

Two supporting tasks are available once you export to a collector. The logs can be stored in files, and content capture, the part of the export that carries content, can be checked on an individual device.

None of these choices depends on the crash reports and product analytics that the app sends to Anthropic by default. The export to your collector is independent of that telemetry, and it is off until you set it up.